Before launching his ticketing tools on a public hostname, Andre asks a simple question: does anything check who is calling? In v2 of the MCP TypeScript SDK, the handler from `createMcpHandler` verifies no tokens. A server exposed beyond localhost should therefore put `requireBearerAuth`, exported by `@modelcontextprotocol/express`, in front of the route:

```typescript
import { createMcpExpressApp, requireBearerAuth } from "@modelcontextprotocol/express";

const serverUrl = new URL("https://mcp.example.com/mcp");
const app = createMcpExpressApp({ host: "0.0.0.0", allowedHosts: ["mcp.example.com"] });
const requireAuth = requireBearerAuth({ verifier, requiredScopes: ["mcp"], expectedResource: serverUrl });
app.all("/mcp", requireAuth, (req, res) => void nodeHandler(req, res, req.body));
```

The `verifier` is an `OAuthTokenVerifier` that Andre writes to check tokens against his authorization server, and `nodeHandler` is the result of `toNodeHandler(handler)`. `requiredScopes` names the scopes required, and `expectedResource` is the server's own URL. Because `requireAuth` comes before the handler in `app.all`, requests meet the token check first.